On Docker Compose, self-hosted Claude Managed Agents gets your private certificate authority's certificate, used for internal Model Context Protocol (MCP) hosts, through a mount in the server's container. Save it as `ca.pem` next to `docker-compose.yml` and make it readable:

```bash
chmod go+r ca.pem
```

In `docker-compose.yml`, the mount to `/etc/cma-server/ca.pem` must be uncommented, and a `cma-server` service that defines its own `volumes:` list needs the mount there as well. Point to it from `.env` with `SSL_CERT_FILE=/etc/cma-server/ca.pem`. These steps are skipped when `.env` already sets `SSL_CERT_FILE`, in which case the certificate goes into whichever file that variable names.